**What a successful skill deletion sends back**

After a skill is deleted through the Claude API's beta endpoint `DELETE /v1/skills/{skill_id}`, the caller receives HTTP status 200 and a JSON body. A sample body looks like this:

```json
{"id": "skill_01JAbcdefghijklmnopqrstuvw", "skill_id": "skill_01JAbcdefghijklmnopqrstuvw", "type": "skill_deleted"}
```

Here `id` and `skill_id` carry the same value, the ID of the skill, while `"type": "skill_deleted"` labels the response. The API reference calls this return value a `BetaDeletedSkill` object.